The admin key that happily lists members and creates workspaces gets rejected the moment a developer at a parcel-locker company tries to create a non-human identity for a notification worker.

That identity is a service account, and this part of the Claude Platform Admin API refuses API keys. Service accounts, federation issuers and federation rules (the pieces of workload identity federation, or WIF) require an `org:admin` OAuth token. The default SDK client reads that token from `ANTHROPIC_AUTH_TOKEN`. When `ANTHROPIC_API_KEY` is also set, the SDK and the `ant` CLI use the API key, so the developer has to unset it for this script.

With the token in place, the Python call is:

```python
sa = client.beta.organization.service_accounts.create(
    name="inference-worker", organization_role="developer"
)
```

The returned `sa.id` is what a federation rule later names as its target. `client.beta.organization` is in SDK releases from August 26, 2026 on.